**How far back `updated_at.gte` can reach**

`updated_at.gte`, like `updated_at.gt`, can't point further back than 30 days on the first page of an `order_by=updated_at` poll of `GET /v1/compliance/apps/sessions/remote`. That endpoint lists remote sessions in the Claude Compliance API for Claude Enterprise organizations. When your break from polling has been longer, run one listing of every session in the default order (newest `created_at` first), and go back to polling afterward.